**Q: I heard Doppel files essentially all of its takedown requests automatically, whatever the channel. Is that accurate?**

Only for one kind. Anthropic's case study on Doppel, a platform that stops phishing and impersonation attacks, says nearly all of Doppel's paid-ad takedown requests are filed automatically. For domain and social media takedown requests, the automated share is a little over half. A takedown request asks for attacker infrastructure or content to be removed, and the level of automation at Doppel depends on the channel: close to complete for paid ads, and just above half for domains and social media.